**First time doing this. I've got a folder of `.jsonl` request captures from testing preserved thinking on Claude Fable 5.2. Where should it live, and what happens to it afterwards?**

Those files hold your end users' real conversations, since redacting them would break the Claude API check that ties `thinking` blocks to earlier content. Four rules follow. Store the folder outside your repository, or make sure version control ignores it. Never commit the captures, and never commit an eval set built from them. Run `prefix_diff.py` and `drop_block_probe.py`, the scripts that diff and replay the captures, only on a machine that is permitted to hold that data. Delete the captures once the migration work is done.